**The BigQuery connector in Claude Tag**

The BigQuery connector for Claude Tag lets Claude run read-only queries against an organization's BigQuery datasets. It works in any channel where the connector is on, so a member there can mention `@Claude` and ask a question that needs a query. Claude authenticates with its own credential, a GCP (Google Cloud) service-account key, and does not use the credential of any person.